# Archiving Memory Stores in Claude Managed Agents on Amazon Bedrock

In Claude Managed Agents on Amazon Bedrock, a memory store is a named container for agent memories. Its object type is `memory_store`. A store becomes part of a session when it is attached to that session through `resources[]`. A store named "User Preferences", for example, might hold per-user preferences and project context for an agent.

A store is archived with one beta endpoint of the API:

```
POST /anthropic/v1/memory_stores/{memory_store_id}/archive
```

The path contains a single parameter, `memory_store_id`. It is a string holding the ID of the store to archive. Memory store IDs begin with `memstore_`, as in `memstore_01Wf3kQ8tZxB2mVr7HcJ4aNd`, so the full path for that store is `/anthropic/v1/memory_stores/memstore_01Wf3kQ8tZxB2mVr7HcJ4aNd/archive`.

Two properties of the operation shape how it should be used. The first is permanence: archiving a memory store can't be undone, so the ID in the path deserves a check before the request is sent. The second concerns repetition: when the store named in the path is already archived, the endpoint returns it unchanged. A second archive call on the same store therefore modifies nothing.

The value that comes back is a `BetaManagedAgentsBedrockMemoryStore` object. This object represents the memory store itself, which means the caller receives the store that the request identified, whether that request was the one that archived it or a later repeat.